**Q: My Claude Managed Agents task only edits local files. How do I set up where it runs, and can I keep it from calling out to arbitrary sites?**

Both choices belong to the environment, which is the container template that Claude Managed Agents sessions run from. Create it in Python with the beta call `client.beta.environments.create`:

```python
from anthropic import Anthropic

client = Anthropic()
env = client.beta.environments.create(
    name="cookbook-iterate-env",
    config={"type": "cloud", "networking": {"type": "limited"}},
)
```

The setting `"type": "cloud"` runs the container in Anthropic's hosted sandbox. The `limited` networking type blocks arbitrary outbound traffic, which suits a task like yours that needs no network access at all. The environment is reusable: pass `env.id` as `environment_id` each time you create a session.